`max_tokens: 64000` is the value to place under `models.settings` for `claude-opus-4-6` and `claude-opus-4-7` in one situation. It applies to self-hosted Claude Managed Agents upgraded from 0.16.0 or earlier, with those models reached through a model gateway or Amazon Bedrock, and only if requests for 128,000 output tokens are refused or throttled there. A gateway or Bedrock setup that accepts such requests without throttling doesn't call for the change.